Residents ask a neighborhood association's chatbot about fence heights and parking, and it lists the bylaw passages behind each answer. Some answers display properly, while others crash the page with a null reference in the loop that prints those passages.

The chatbot uses citations in the Claude API C# SDK, where each text block in a response exposes the passages it cites through `TextBlock.Citations`. That property is null when a block cites nothing, so looping over it directly fails on such a block. Falling back to an empty collection with `??` solves it:

```csharp
foreach (var block in response.Content)
{
    if (!block.TryPickText(out var text)) continue;
    Console.WriteLine(text.Text);

    foreach (var citation in text.Citations ?? [])
    {
        if (citation.Value is CitationCharLocation c)
            Console.WriteLine(c.CitedText);
    }
}
```

A block without citations now prints its text and skips the inner loop. `CitationCharLocation` is the citation type for plain text documents.